Two colleagues at a logistics firm disagree about a five-slide update on warehouse locations. One wants an introduction, dividers and a wrap-up, and the other thinks that is too much for five slides.

Anthropic's pptx skill, the PowerPoint instructions for Claude published in the anthropics/skills repository on GitHub, advises matching structure to the size of the deck. A short deck might not need an introduction and a conclusion, while a long deck might need dividers between topics. Five slides might do without the extra framing.

The skill also says to build toward what the deck is for. It lists five purposes: a decision, consensus, a celebration, resolving a disagreement, or opening a discussion. If managers must choose a warehouse site at the meeting, the update should build toward that decision.